**Q: Is there a repo for MCP Server Cards? I'd like to look at the work directly.**

Yes. The MCP Server Card Working Group lists one repository among its resources, hosted on GitHub as `modelcontextprotocol/experimental-ext-server-card`, at https://github.com/modelcontextprotocol/experimental-ext-server-card. It is the experimental extension repository for Server Cards, the standardized documents that the group is defining so that Model Context Protocol clients can discover them for a given server. Keep the word "experimental" in mind when you read it. The related specification proposal, SEP-2127, lives separately as pull request 2127 in `modelcontextprotocol/modelcontextprotocol` and was listed as Draft in the group's charter dated 2026-03-26.